**Who writes the code that trims web search results?**

*I saw "dynamic filtering" mentioned for Claude API web search and assumed I supply a filter function. What signature does it need?*

You supply nothing of the kind. Claude itself writes and executes the code, and that code filters the search results before they enter the context window. The gains are better accuracy and better token efficiency.

Two conditions apply. The model must be Claude 4.6 or later, a group that includes the Fable and Mythos models. The tool version must be `web_search_20260209`, `web_fetch_20260209` or a later one, such as `web_search_20260318` or `web_fetch_20260318`.